A university is retiring a course-planning agent's link to its timetable tool, and the developer needs a runbook that covers the helper agents as well.

The agent gets its OAuth tokens through workload authorization grants (beta) in self-hosted Claude Managed Agents. Stopping that access takes four steps:

1. Remove the MCP server's entries and toolsets from the agent, and from every subagent listed by any version of the agent.
2. Have the authorization server refuse the agent and those subagents and revoke their tokens.
3. Restart the self-hosted servers.
4. Revoke any other vault credential for that MCP server at the place where it was issued.

Step 1 includes subagents named only in older versions. The `wag` credential and its vault stay in place throughout, since removing them makes running sessions call the MCP server with another credential or none.